A Business Associate Agreement (BAA) with Anthropic combined with Legacy Zero Data Retention (ZDR) changes how a company adopts Enterprise Frontier Safeguards (EFS, in beta). A company that has both should use EFS in a new organization. It must not confirm that its current Claude organization is free of protected health information (PHI). The warning covers both channels: the Verification Portal, which is Anthropic's site for applying to programs, and the company's Anthropic account team.